**Q: Wire protocol between an MCP App and its host: plain MCP, or something custom?**

It's a JSON-RPC protocol that forms its own dialect of the Model Context Protocol (MCP). An MCP App is the interactive HTML interface that a host renders in the chat, and the requests and notifications between the two fall into three groups. Some are shared with the core MCP protocol, such as `tools/call`. Some are similar to core MCP messages, such as `ui/initialize`. Most are new, and their method names carry the `ui/` prefix. Knowing core MCP covers part of the vocabulary, but not the majority of it.